**Users stare at a blank panel until my Managed Agents agent finishes its message. Can Go show the text while it's being written?**

Yes, with live previews, the Claude Managed Agents feature that streams an agent message in pieces called deltas. The Go SDK stitches the pieces together for you. There are four steps: request the deltas when opening the stream, declare an accumulator, pass it every event, and read the text whenever an `event_delta` arrives.

```go
stream := client.Beta.Sessions.Events.StreamEvents(ctx, session.ID, anthropic.BetaSessionEventStreamParams{
    EventDeltas: []anthropic.BetaManagedAgentsDeltaType{"agent.message"},
})
defer stream.Close()

var acc anthropic.BetaManagedAgentsEventAccumulator
for stream.Next() {
    event := stream.Current()
    acc.Accumulate(event)
    // on an event_delta, show acc.AgentMessageText(event.EventID)
}
```

`acc.AgentMessageText(event.EventID)` holds the message text received up to that point.